A newsroom is piloting a research agent. During the first weeks the editors want to approve every action, and they expect to loosen that once they have seen it work. The developer wonders where the rule belongs and whether changing it means building a new agent.

With Claude Managed Agents (beta), the rule is a permission policy, which controls which tool calls can run. It is set in the agent's `tools` configuration (`Tools` in C# and Go) at creation. In Python:

```python
agent = client.beta.agents.create(
    name="Research Assistant",
    model="claude-opus-5-6",
    tools=[
        {
            "type": "agent_toolset_20260401",
            "default_config": {
                "permission_policy": {"type": "always_ask"},
            },
        },
    ],
)
```

Here `always_ask` makes each call wait for approval. The policies can be changed later by updating the agent, so no replacement agent is needed. The update applies to sessions created afterward.